**Briefing: PlayMCP in the Claude marketplace**

PlayMCP has a listing in the Claude marketplace on claude.com, filed among the plugins at https://claude.com/marketplace/plugins/playmcp. Its one-line description reads "Connect and use PlayMCP servers in your toolbox", and the page offers an "Add to Claude" option, which opens in a new tab.

Below that summary, the listing describes the offering in a single sentence: "You can add a variety of MCP servers, including Kakao services registered in PlayMCP, to your toolbox and use them through the Connector."

That sentence separates two actions. The first is adding: a user places MCP servers into a toolbox, which is the listing's word for the place where the added servers go. The second is using: once the servers are in the toolbox, the user works with them through what the listing calls the Connector.

On scope, the PlayMCP listing speaks of a variety of MCP servers and singles out one group as part of that range, the Kakao services registered in PlayMCP. The word "including" presents those Kakao services as an example within the wider set and does not limit the toolbox to them.